`CLAUDE_RUNNER_REPORT_READY_IDLE` is set to `1` by the runner of a Claude Code self-hosted environment, a public beta feature on Team and Enterprise plans. It makes the child, meaning the Claude Code process serving the session, report when the session has loaded with nothing to run. Version v2.1.337 or later is required on both the runner and the child. If a wrapper script (the executable configured with `--exec-path`) rebuilds the child's environment, it must carry this variable over. Leaving it out keeps the `ready_idle_sessions` metric at `0`.